**`resource_arn` in a Bedrock List Sessions response**

`resource_arn` is a string-or-null field on each session returned by the beta List Sessions endpoint for Managed Agents on Amazon Bedrock (`GET /anthropic/v1/sessions`). It contains the ARN (Amazon Resource Name) of the session itself and is not the ARN of an IAM role. The value never changes and has a maximum length of 512 characters. A session that was created without an ARN has null here.

```json
{ "id": "sesn_011CZkZAtmR3yMPDzynEDxu7", "resource_arn": null }
```